A support lead at a ticketing vendor keeps receiving the same complaint: customers reload the page or restart their assistant app, and the draft they were building disappears. The vendor's HTTP server files each draft under the connection identifier that the client sends.

That identifier is the `Mcp-Session-Id` header of the Model Context Protocol (MCP). SEP-2567 (created 2026-03-11, status Final) notes that resuming session-based state requires the client to persist and resend `Mcp-Session-Id` out of band, and that almost no clients do. The proposal removes the header and points to explicit handles: IDs returned in tool results, which live in the chat transcript, so resumption is consistent across clients that persist their chats. The vendor's migration is mechanical. It replaces the session-scoped state map with a handle-keyed map, adds a `create_*` tool, and adds the handle as a parameter to stateful tools.